The `--help` flag, typed at the end of an `ant` subcommand, reports the flags and parameters which that subcommand accepts. `ant` is the Claude API's command-line interface, and its commands take the form `ant <resource>[:<subresource>] <action> [flags]`. For the file upload command, the lookup is:

```bash
ant files upload --help
```

This works for any subcommand, beta ones included. Without a subcommand, `ant --help` answers a different question and prints the full resource list.